**How an MCP server tells clients that its tools changed**

Suppose a Model Context Protocol server gains or loses a tool while clients are using it. In the 2026-07-28 version of the MCP specification, the recommendation to announce the change depends on two conditions. The server must have advertised `listChanged` within its `tools` capability, which signals that it emits change notifications. The client must have asked for them by opening a `subscriptions/listen` stream with `toolsListChanged: true`. When both hold, the server SHOULD notify that client, and the method name of the notification is `notifications/tools/list_changed`.